**Q: Our Claude API app scores well on our eval, but we wrote all the test cases ourselves in an afternoon. How do we know the number means anything for real users?**

Check whether the cases resemble what the app actually receives. Pull a handful of eval cases and set them beside production traffic. The goal is a realistic distribution, meaning the mix of requests in the eval looks like the mix your users send.

If you spot an obvious divergence, state it up front when you present the results. For example, your cases might be tidy, complete questions while real requests are short fragments. Naming that gap lets readers calibrate how far the score transfers to production.